**Asked to log in again every morning**

Yuki, a data analyst on Linux, has to sign in to her company's managed MCP servers each time she starts Claude Desktop, while coworkers stay connected for weeks. Normally, Claude Desktop stores OAuth tokens on the device, encrypted with the operating system's secure storage, and refreshes them in the background before they expire.

When that storage can't be used, the app keeps tokens in memory only, so users sign in again at every start:

- Linux without an unlocked keyring, in Claude Desktop 20.10192.0 or later
- A Mac whose keychain can't be opened, in 20.12914.0 or later
- Windows while secure storage isn't available, in 20.12914.0 or later

Yuki's machine runs without an unlocked keyring, which explains the repeated prompts. The tokens need an unlocked keyring to be stored across restarts.